**Q: I'm new to all this and my files are a mix of formats. What's the easiest possible way to break them into pieces for a RAG app that calls the Claude API?**

Start with size-based chunking, the simplest approach for a RAG (Retrieval Augmented Generation) pipeline. You divide the text into strings of equal length. A 325-character document, for instance, could become three chunks of roughly 108 characters each. Two things make it attractive for a mixed pile of files like yours: it is easy to implement, and it works with any type of document. It does have downsides, since cuts can fall in the middle of words and separate headers from their content. Adding overlap between neighboring chunks addresses those issues.